**Skill versions list only gives me 20 rows. How do I get more per call?**

Twenty is the default page size of List Skill Versions, the beta Claude API endpoint at `GET /v1/skills/{skill_id}/versions`. To change it, add the optional `limit` query parameter, which controls how many results each page holds. The smallest accepted value is 1 and the largest is 1000. This request asks for the maximum:

```bash
curl "https://api.anthropic.com/v1/skills/$SKILL_ID/versions?limit=1000" \
    -H 'anthropic-version: 2026-10-21' \
    -H "Authorization: Bearer $ANTHROPIC_API_KEY"
```

Without `limit`, each page falls back to 20 results. If more versions remain after a page, the response's `next_page` token lets you fetch them.